**My always-on worker never needed any setup for the work secret. A colleague's per-session sandboxes do. Which of us has it wrong?**

Neither of you. On Claude Managed Agents self-hosted environments, the delivery of the per-session work secret depends on the design. Your in-process `EnvironmentWorker` reads it straight off the work item it claims, so there is nothing to configure. In a sandbox-per-session design, your colleague has to move it into the session's sandbox. One way is forwarding `ANTHROPIC_WORK_SECRET`, which `.handle_item()` (`.handleItem()` in TypeScript, `.HandleItem()` in Go) falls back to. The other is passing it explicitly as `work_secret=` in Python, `workSecret` in TypeScript or `WorkSecret` in Go. Either way it goes only to that session's sandbox and stays out of images, shared volumes and logs.